`CLAUDE_CODE_SIMPLE_SYSTEM_PROMPT=0` keeps Claude Code's full system prompt in a case where version 2.1.312 switched to the shorter one. From that release, Claude Code on Bedrock, Vertex, Foundry and Mantle uses the shorter system prompt for model names it doesn't recognize, such as custom deployment names and inference profile ARNs. The shorter prompt applies even when such a name fronts Sonnet or Haiku.

```
CLAUDE_CODE_SIMPLE_SYSTEM_PROMPT=0
```